**Q: I assumed "latency pressure" meant rewriting the system prompts to be all about speed. What does the Claude Cookbook actually add?**

It adds one sentence, and that sentence is the only difference from the stock prompts. In the Python notebook "Multi-agent teams under latency pressure and budgets", the constant `TIME_MATTERS` reads:

> Time matters here: do not spend time that can be avoided, and the earlier a correct result is obtained, the better.

When pressure is on, the sentence goes at the end of the lead agent's task prompt and at the end of every helper's brief, alongside the shared elapsed-time clock line:

```python
time_matters = TIME_MATTERS if latency_pressure else ""
# lead:   task=question + time_matters
# helper: task=f"{args['base_instruction']}\n\n{brief}".strip() + time_matters
```

The notebook defaults to `claude-fable-5-1`; the technique has not been fully tested on Claude Opus 5 and earlier models.